Onomatopoeia, meaning words that imitate sounds, and specialized expressions are among the complex elements in manga translation. Anthropic's case study describes a company that translated both successfully with Claude, so that its human translators could concentrate on the creative and nuanced side of localization. The same company kept the adoption rate of Claude-generated translations at 50-75%. It is the manga startup Orange.